**If the refresh succeeds but saving the tokens fails, does the sample just refresh again to get another pair?**

It doesn't. When only the write to your secret store fails, Anthropic's full refresh sample for Linked billing (Claude Platform OAuth, a Beta Service) retries the write and leaves the refresh alone. If the Python `refresh_connection()` then fails with `RefreshOnHoldError`, the tokens to store are on the error:

```python
class RefreshOnHoldError(Exception):
    """The refresh token must not be sent again. Don't catch this to try again.

    If new_tokens is set, only the write failed: store those tokens.
    """

    new_tokens: ConnectionTokens | None = None
```

`ConnectionTokens` is the sample's record of a customer's tokens and expiry times. The field is `newTokens` in TypeScript, Java and PHP, and `NewTokens` in C# and Go.